A marketing coordinator at a bicycle accessories company has a new waterproof saddlebag to promote and a meeting on Friday. Every video idea he has written down is a variation on the same product close-up, and he needs options that really differ and that his two-person team could film.

`reels-concept-angles` is built for this step. It is an instruction-only skill in Instagram Reels Skills - Automations.app, a plugin listed in the Claude marketplace. Its starting point can be a product, an audience insight or an editorial brief, and it turns that input into distinct Instagram Reels concepts. The concepts come with a visible payoff, proof and production constraints.

The saddlebag qualifies as the product input. Distinct concepts answer the coordinator's repetition problem, and the production constraints speak to what it would take to film them.